**Q: My understanding is that a US patent with a missed maintenance fee no longer blocks anything. Does the ip-legal fto-triage skill treat it that way?**

Yes. The freedom-to-operate triage skill, in the ip-legal plugin of Anthropic's claude-for-legal repository, states that a US patent that has failed a 3.5-, 7.5- or 11.5-year maintenance fee is expired and not a bar. For the expiration date, it says to check USPTO PAIR, PatentCenter or the foreign equivalent, taking account of term adjustments, term extensions and terminal disclaimers. One caution applies: when a patent appears expired, abandoned or unenforceable, the skill leaves confirmation of in-force status to an attorney, and the triage does not confirm it.